**Q: Inherited a Claude Sonnet 4.5 codebase with prefills, `output_format`, and a pile of beta headers. What survives on Claude Sonnet 5.6?**

A: Plan on four changes in your Messages API code:

- Replace assistant prefills (text you supply as the start of the assistant's reply). They return errors on Claude Sonnet 5.6.
- Check how you parse tool input.
- Remove unneeded beta headers: `context-1m-2025-08-07` and `interleaved-thinking-2025-05-14`. Replace `fine-grained-tool-streaming-2025-05-14` with `eager_input_streaming: true` on each user-defined tool that needs it.
- Replace the `output_format` parameter.

The first three apply when migrating from Claude Sonnet 4.5, Sonnet 4, or Claude Haiku 4.5. The `output_format` step applies only to Sonnet 4.5 and Haiku 4.5. Sonnet 4 code also drops `output-128k-2025-02-19` and `token-efficient-tools-2025-02-19`.